**How Claude decides whether to load a skill**

To choose whether a skill should be loaded, Claude relies on a short header that can be as small as two fields:

```yaml
---
name: your-skill-name
description: What it does. Use when user asks to [specific phrases].
---
```

"That's all you need to start," says Anthropic's guide to building skills for Claude. The value of `name` uses lowercase hyphenated words (kebab-case), avoids spaces and capitals, and ought to be the same as the skill's folder name. This header is the YAML frontmatter, which the guide ranks as a skill's most important part.